In the Messages API, domain lists and location settings sit on the web search tool object in a request's `tools`. A team moving that configuration to Claude Managed Agents needs a different home for it. To admit only certain domains with `allowed_domains`, or exclude some with `blocked_domains`, and to localize results with `user_location`, the team sets those fields on the `web_search` entry of the agent toolset, where web search is on by default.